Reviewers on Hana's team keep replying to her bug reports with one question: does it actually crash? Her vulnerability-finding agent, written in Python with the Claude Agent SDK, only reads C source through file tools, so she has been compiling and testing each finding by hand.

The Claude Cookbook's vulnerability detection tutorial, published April 22, 2026, suggested letting the agent do this. Add `"Bash"` to `allowed_tools`, the option listing the agent's tools, so that it can compile the target with `-fsanitize=address` and confirm crashes. The condition is that the agent runs inside a sandboxed container.

```python
from claude_agent_sdk import ClaudeAgentOptions

# Run only inside a sandboxed container
options = ClaudeAgentOptions(
    model="claude-opus-4-7",
    cwd="/work/checkout",
    allowed_tools=["Read", "Grep", "Glob", "Bash"],
)
```

The tutorial's triage step set `disallowed_tools=["Bash"]`, so Hana should check options copied from it for that line. She also needs authorization to assess the code she targets.